Crew rosters for a ferry operator are drafted by an agent, and the dispatcher's laptop follows along from a ship whose link keeps cutting out. The developer added a retry loop that reopens the live feed, yet some roster changes still go unseen.

Retrying alone cannot close the gap, because the Claude Managed Agents SSE (Server-Sent Events) stream delivers only what happens after it opens. The fix is the consolidation pattern, run on the first connect and on every reconnect:

1. Open the SSE stream for the session.
2. Fetch the session's event history, which covers anything emitted while the laptop was offline.
3. Yield the history first and then the stream, deduplicating by `event.id`.

The order is deliberate. With the stream opened before the history fetch, the two overlap, and the ID check removes events that arrive through both.